# Two paths back to your app: the browser and the back end

During a Claude Platform OAuth flow (beta; behavior can change), your app talks to `auth.claude.com` through two routes, and each reports failure in its own way.

The back-end route covers the pushed authorization request (PAR) endpoint, the token endpoint and the revocation endpoint. A refusal there normally arrives as a JSON body with `error` and `error_description`, and most revocation refusals use HTTP 400.

The browser route is the approval page. When something fails there, the browser lands on your redirect URI with four query parameters: `error`, `error_description`, `state` and `iss`. These errors follow OAuth 2.0 (RFC 6749). `access_denied` covers a person who declined as well as a person who can't approve the request. `server_error` means `auth.claude.com` failed to process the request, and the right response is to ask the person to try again.

A single redirect error falls outside the standard: `user_profile_already_linked`. It reports one of two conflicts. Either the customer's organization already links to your app through a different user profile, or this user profile already links to your app through a different organization. The error travels on both routes. The token endpoint returns it when the profile or the organization was linked another way in the gap between approval and code exchange, so a handler that checks only the redirect misses that case.

One failure uses neither route. The PAR endpoint issues a `request_uri` that lasts 10 minutes and works once. If it has expired or was used already, `auth.claude.com` displays its own error page and the browser is never sent back to you. Your callback receives nothing, and the flow restarts with a new pushed authorization request.